html-plan, a community plugin listed in the anthropics/claude-plugins-community repository, has one dependency: `node`. The plugin produces a plan as one HTML page, and it uses `node` to pack that page into a single file. Its README states the requirement and then adds, "No other dependencies."